**`compare()`: median latency across request variants**

`compare()` is a Python function in the Claude Cookbook's latency optimization notebook for comparing Claude API request variants. It takes a dict that maps labels to zero-argument functions, each returning a dict of numbers such as seconds and token counts. Every variant runs `repeats` times, 3 by default. The runs alternate between variants so that a change in load hits all of them, and the result is the median of each number per label.

```python
def compare(variants, repeats=3):
    runs = {label: [] for label in variants}
    for _ in range(repeats):
        for label, run in variants.items():
            runs[label].append(run())
    return {
        label: {k: statistics.median(r[k] for r in got) for k in got[0]}
        for label, got in runs.items()
    }
```